Unsigned paintings keep jamming an auction house's listing tool. The prompt tells Claude Sonnet 5.6 to leave the artist blank when unknown, the JSON layout insists on a name, and automatic retries fail repeatedly.

With structured outputs in the Claude API, every reply needs a place in the schema. Wherever the prompt allows a missing value, allow `null`:

```json
{
  "type": "object",
  "properties": { "artist": { "type": ["string", "null"] } },
  "required": ["artist"],
  "additionalProperties": false
}
```

OpenAPI's `nullable` is no substitute: it returns a 400 on Claude Opus 5.6 and Claude Sonnet 5.6.

On those two models, output that never matches ends with `stop_reason: "schema_enforcement_failed"`. Resending rarely helps when the input lacks a required value or is a case the schema can't express, such as one lot holding several works. Log such a request or pass it to a cataloguer.